**Who can change the workspaces of a Claude OpenTelemetry destination**

A destination is the OTLP endpoint, plus authentication, to which the Claude API sends OpenTelemetry spans, and it receives spans for the workspaces that it covers. Three cases show who may adjust that coverage.

*An organization admin in the Claude Console.* The admin role can add and change destinations. To edit coverage after creation, the admin opens the OpenTelemetry settings page, makes sure the **Workspace** filter shows **All**, and clicks the destination. The changes go in the **Workspaces** section and are stored with **Save**.

*A developer who administers one workspace.* The developer role alone can view destinations. Combined with the Workspace Admin role in a workspace, it allows a narrow edit: adding that workspace to a destination whose coverage is **Selected** (only chosen workspaces), or removing it. The path differs from the admin's. This user sets the **Workspace** filter to their workspace and opens the **More actions** menu in the destination's row.

*A user of Claude Platform on AWS.* The Console there has no Workspace Admin role. Whether someone can add a workspace to a destination or remove it is settled by the IAM policy, which also determines who can manage destinations in general. Admin API requests are signed with AWS credentials and addressed to this host:

```
https://aws-external-anthropic.{region}.api.aws
```

The `{region}` in that address limits coverage edits. One request can include only workspaces that belong to your AWS account and are in the Region to which the request is sent. A workspace in a different Region, or in a different AWS account, can't be part of that request.